When Claude Code is installed on Windows but its folder is absent from PATH, the list of directories searched for programs, two PowerShell commands repair it for your user account. The first stores the existing User PATH in `$currentPath`, and the second saves a new value that ends with the install folder:

```powershell
$currentPath = [Environment]::GetEnvironmentVariable('PATH', 'User')
[Environment]::SetEnvironmentVariable('PATH', ("$currentPath;$env:USERPROFILE\.local\bin" -replace ';+', ';').TrimStart(';'), 'User')
```

Close and reopen the terminal afterward, then test the result:

```powershell
claude --version
```